**`closed.hosts` pairs the server's name with its IP address**

`closed.hosts`, inside the `egress` block of `cma-values.yaml`, gives self-hosted Claude Managed Agents sandboxes on Kubernetes the server's address, since `closed` mode has no DNS. After installing the server, print it:

```bash
kubectl -n cma-server get svc cma-server -o jsonpath='{.spec.clusterIP}'
```

Substitute this for the entire `egress` block, with your address:

```yaml
egress:
  mode: closed
  closed:
    hosts:
      - name: cma-server.cma-server.svc
        address: 10.96.0.20   # your server's address
  cmaServer:
    pods:
      namespace: cma-server
      matchLabels:
        anthropic.com/role: server
    port: 8400
```

With `earlierNames: true` in the server values file, the Service is `cma-onprem`. Applying this change to an existing install permanently deletes every session's `/workspace` files.